# DualEntry Plugin for Claude: Questions and Answers

**We keep our books in DualEntry and I use Claude all day. Is there any way to connect the two?**

Yes. DualEntry has a plugin on the Claude marketplace, at claude.com/marketplace/plugins/dualentry. It lets you search, create and manage your DualEntry accounting data from inside a Claude conversation. The listing sums up the idea in one line: "Run your books without leaving the conversation." The work it describes covers ledger records, revenue recognition contracts, fixed assets, bank reconciliation, transaction lookup and audit trails. The listing has an "Add to Claude" button and names 24 tools.

**If I add the DualEntry plugin, does Claude get to see the whole ledger regardless of my role?**

No. According to the plugin's Claude marketplace listing, "Access is governed by your existing DualEntry role and permissions." The role you already hold in DualEntry decides what the plugin can reach on your behalf. Within that limit, the listing says the DualEntry plugin can both access and create financial records across your ledger, so it is more than a read-only connection. Reading records and creating them both fall under the same DualEntry permissions.

**Rev rec contracts through Claude. Possible with DualEntry?**

It is. The DualEntry plugin for Claude can draft revenue recognition contracts, and the marketplace listing says these come with automated billing and recognition schedules. Three of its tools deal with contracts: `create_contract`, `get_contract_detail` and `preview_contract_schedule`. Going by their names, the first creates a contract, the second retrieves a contract's details, and the third previews a contract's schedule. The listing gives these tools by name only and doesn't document their parameters.

**I'm new to our finance team and was told the DualEntry plugin can handle equipment we buy and depreciate over time. Is that right?**

That's right. The accounting term is capitalizing a fixed asset, and the DualEntry plugin for Claude can capitalize fixed assets with full depreciation schedules. Five tools cover the assets themselves: `create_fixed_asset`, `preview_fixed_asset_schedule`, `get_fixed_asset_schedule`, `patch_fixed_asset` and `delete_fixed_asset`. The names point to creating an asset, previewing or fetching its schedule, changing it and removing it. Two more tools work with depreciation books, namely `get_depreciation_book` and `list_depreciation_books`, which brings the group to seven.

**Reconciling the bank account eats most of my month-end close. What does the DualEntry plugin do about that?**

The DualEntry plugin for Claude lets you review bank-match suggestions, which its marketplace listing presents as a way to speed up reconciliation. The banking side has five tools. For matches there are `list_bank_match_suggestions`, `create_bank_match` and `get_bank_match_status_counts`. For the bank transactions themselves there are `get_bank_transaction` and `list_bank_transactions`. As the names indicate, the plugin can list suggested matches, create a match, and report counts of matches by status, all from a Claude conversation.

**All I have is a transaction number. Can Claude find it in DualEntry and show what happened to it?**

With the DualEntry plugin, yes. The plugin's listing on the Claude marketplace says it can look up any transaction by number and trace audit trails. Its record tools number six: `get_record_by_number`, `get_record_detail`, `get_record_history`, `get_related_records`, `search_records` and `save_record`. The name `get_record_by_number` fits your case of starting from a number, and `get_record_history` is the one named for a record's history. The others cover a record's details, related records, searching and saving.

**I assume I have to type a vendor's name exactly as it's stored in DualEntry, or the plugin won't find it?**

An exact name isn't required. The DualEntry plugin for Claude can fuzzy-match customers, vendors and accounts, according to its marketplace listing. Fuzzy matching means finding close matches as well as exact ones, so an approximate vendor name is the kind of input it is meant for. The plugin's tool list includes two tools for entities, `search_entities` and `save_entity`. It also includes a separate tool called `list_companies`.